Teachers once spent 20-30 minutes of admin work on each class roster, and a Claude-powered teaching assistant brought that down to seconds, Anthropic reported in its November 2025 article "Building AI agents for startups." The assistant is Sidekick. It belongs to ClassDojo, the education platform whose reach Anthropic put at that time at 45 million users and 90% of US elementary schools.